**Q: I see a `remote_tool_call` event in a remote session transcript from the Compliance API. That proves the user's computer ran the tool, right?**

It doesn't. In the response of GET `/v1/compliance/apps/sessions/remote/{claude_remote_session_id}/messages`, a Control block (`type: "control"`) names its kind of event in `subtype`:

- `permission_request`: a request for permission to call a tool.
- `permission_response`: an answer to such a request.
- `remote_tool_call`: the server sent the user's computer a request to make a tool call, to decline it, or to say what became of it.
- `remote_tool_result`: the server refused such a request.

One call can have several `remote_tool_call` and `remote_tool_result` events, and none of them shows whether the computer ran the call. Despite its name, `remote_tool_result` is a refusal and holds no tool output.